A gardening-advice app answers questions from an uploaded planting guide. The developer types the guide's name into the prompt by hand and adds a sentence asking Claude to say where in the guide each answer comes from.

The Messages API on Claude Platform has fields for a name and for citations on the `document` content block. A block that references a Files API upload with `source: { type: "file", file_id }` can also carry a `title`, and it can turn on citations with `citations: { enabled: true }`. In the TypeScript SDK, where `uploaded` is the object returned by `client.files.upload`:

```typescript
{
  type: "document",
  source: { type: "file", file_id: uploaded.id },
  title: "Spring Planting Guide",
  citations: { enabled: true },
}
```

`title` and `citations` sit on the document block itself, next to `source` and not inside it. The block goes in the user message's `content` array along with the text question.